An MCP server connected to a Claude Managed Agents (beta) agent may gain new tools over time, and a toolset-wide permission policy extends to those additions. That policy is the one placed in `default_config.permission_policy` of the `mcp_toolset` entry. Under the Python configuration below, a tool that the `github` server adds later also runs without a check:

```python
tools = [
    {
        "type": "mcp_toolset",
        "mcp_server_name": "github",
        "default_config": {"permission_policy": {"type": "always_allow"}},
    },
]
```